**Q: I'm a developer who likes seeing under the hood. What can Claude inspect about my apps and builds through the Nimbus Land plugin?**

The Nimbus Land plugin lists nine tools for looking at apps, builds, configuration and databases. For apps, there are `get_app`, `list_apps`, `get_app_health` and `get_app_logs`. Builds are covered by `get_build`, `get_build_logs` and `list_builds`. The last two are `get_env` for configuration and `list_databases` for databases. These match what Nimbus Land's Claude marketplace listing says Claude does after a deployment, such as checking status and reading logs and build logs. On environment variables, the listing notes that secret values stay masked.